# Decision guide: request a proof or compute it from tiles

To confirm that an Access Transparency transparency log (beta) has only grown, a verifier needs a consistency proof: hashes showing that the latest checkpoint extends an earlier one. A checkpoint is the log's signed commitment to its entries. The Compliance API supports two routes.

**Ask the API** when one call suits you best. Give `from` the tree size of the checkpoint you kept:

```bash
curl --fail-with-body -sS -G \
  "https://api.anthropic.com/v1/compliance/transparency_log/consistency" \
  --data-urlencode "from=1180" \
  -H "x-api-key: $ANTHROPIC_COMPLIANCE_ACCESS_KEY" \
  -H "anthropic-version: 2026-10-21"
```

The reply is JSON with `type` equal to `transparency_log_consistency_proof`, a `hashes` array of base64 strings in RFC 9162 order, and `checkpoint`, the latest signed checkpoint with its tree size. The target is always the latest published checkpoint.

**Compute it yourself** when you use tlog-tiles tooling. Such clients derive proofs from hash tiles, fetched at `GET /v1/compliance/transparency_log/tile/{level}/{index}`. A tile is raw `application/octet-stream` data made of 32-byte SHA-256 hashes placed end to end.

**Use entry bundles for leaf content.** The other binary resource, `GET /v1/compliance/transparency_log/tile/entries/{index}`, returns consecutive leaf entries, each behind a big-endian `uint16` length. It gives you the entries themselves and has the same content type.

Both proof routes start from a checkpoint in your own storage. The API does not serve historical checkpoints, so save them as they arrive.